**Collecting a password or API key through an MCP server**

When a Model Context Protocol (MCP) server needs a user's password, API key, access token or payment credential, it has to use URL mode elicitation, which sends the user to an external URL so the interaction does not pass through the MCP client. The other elicitation mode, where the client gathers schema-described answers and returns them to the server, is off limits for such secrets. That mode is called form mode, and the 2026-07-28 specification states the ban as a MUST NOT.